**Working with a tunnel's token in the Claude API**

Two things can be done to a tunnel's token through the deprecated organization tunnel endpoints of the Claude API: revealing it and rotating it. Revealing is a POST request, not a GET:

```
POST /v1/organizations/tunnels/{tunnel_id}/reveal_token
```

Rotating is also a POST, sent to a sibling path:

```
POST /v1/organizations/tunnels/{tunnel_id}/rotate_token
```

In both, `{tunnel_id}` stands for the tunnel's ID. The MCP Tunnels reference lists them, both marked Deprecated, as Reveal Tunnel Token and Rotate Tunnel Token.